The date parser on Felix's pull request now accepts input that he meant to reject. An automated fix turned the test green, but it isn't the behavior he wants, and he needs to back it out.

The fix came from PR Steward, the agent that works on GitHub pull requests you open in repositories where it's on. To undo a push, find the commits to revert in the progress comment posted after that push, which says what changed and how to undo it:

```text
Pushed a1b2c3d: parse_date now accepts a date with no time zone, which is the case that test_parse_date covers. To undo it, revert a1b2c3d, or remove the claude-pr-steward-watching label to stop me entirely.
```

Felix reverts `a1b2c3d`. If he had muted PR Steward's comments, he would look for the fix in the pull request's commit list instead.